**`inferenceGatewayOidc.resource` in Claude Desktop**

`inferenceGatewayOidc.resource` is a string subfield that arrived in the managed configuration of Claude Desktop v1.30096.1 (2026-08-13). It holds an RFC 8707 resource indicator, which the app sends on gateway sign-in and on token refresh. With it, the identity provider (IdP) audience-restricts the access token to the gateway. Leave the subfield unset for Microsoft Entra ID. The JSON form, for local-file or bootstrap configuration, is `inference.credential.oidc.resource`:

```json
{
  "inference": {
    "credential": {
      "oidc": {
        "resource": "<string>"
      }
    }
  }
}
```